Dana, a second-year law student, wants to pass her Contracts study plan around her study group. She thinks the banner at the top looks fussy and asks for a clean copy without it.

The plan came from the exam-forecast skill in the law-student plugin, part of Anthropic's claude-for-legal GitHub repository. That skill tells Claude to put this header, word for word, on the first line of every forecast, in chat and in the saved file:

```
STUDY NOTES — NOT LEGAL ADVICE
```

Claude is instructed not to omit, rephrase or relocate it. According to the skill, the line is not a disclaimer a student can ask to drop. It is the output's identity, and it stops a reader from mistaking the forecast for a predicted exam or for legal advice. Dana's copy keeps the header on line one.